**Q: After the tests run, I figured Claude should look over the outputs, fix the obvious problems in the skill, and only then show me results. Isn't that how skill-creator works?**

The order is the reverse. The skill-creator skill in the anthropics/claude-plugins-official repository tells Claude, in both Cowork and Claude Code, to always generate the eval viewer after running tests and before evaluating results or revising the skill itself. The viewer shows the test results for human review, and it must be made with `generate_review.py`, not custom HTML. The aim is to get examples in front of the human as soon as possible.

The skill puts the rule in capitals, "GENERATE THE EVAL VIEWER *BEFORE* evaluating inputs yourself", because, by its account, the Cowork setup seems to disincline Claude from generating the viewer.